`ANTHROPIC_OPEN_TELEMETRY` is the environment variable that turns off the Anthropic SDK's OpenTelemetry spans when set to `false`, so it is one thing to inspect if the SDK emits none. Two other checks go with it. The tracer provider, the object that creates spans and passes them to your exporter, must be registered before the first call. The SDK should also be installed or upgraded to the latest version, for example with `pip install --upgrade anthropic` in Python.